Each practice-area intake template in Claude for Law School Clinics, a plugin in Anthropic's claude-for-legal repository, has three kinds of content for the `/client-intake` skill. It gives the questions to ask, puts them in the order they should be asked, and adds notes on sensitive handling. The example given for such a note concerns criminal history in an immigration intake, where the interviewer should explain why the question is being asked.